**What does programmatic tool calling actually do in an MCP client?**

It moves the handling of tool results out of the model's context and into a code-execution sandbox. An MCP (Model Context Protocol) client is the agent side of the connection: it orchestrates the capabilities a server exposes and manages context. Without this pattern, each tool's output goes back to the model raw. With programmatic tool calling, the agent works across several calls in code, looping over results, filtering them and aggregating them, and only the final output enters the context window. Anthropic presents it as one of its patterns for making MCP clients more context-efficient in the April 22, 2026 post "Building agents that reach production systems with MCP."